**`anthropic-version` and `anthropic-workspace-id` on Retrieve a Message Batch**

`anthropic-version` and `anthropic-workspace-id` are the two headers listed for the Claude API's Retrieve a Message Batch endpoint, `GET /v1/messages/batches/{message_batch_id}`. Each one takes a string value, and each is optional. The curl example for `api.anthropic.com` sends the first of them and omits the second:

```bash
-H 'anthropic-version: 2026-10-21'
```